**Does turning Claude Tag off by default affect Slack DMs and Enterprise Grid channels?**

*We're limiting Claude to approved channels. What about direct messages? And we're on Grid, if that matters.*

It matters, and the two kinds of direct message behave differently. The off-by-default procedure has an owner turn off **Enable Claude Tag in Slack** and has you clear stored `true` values of `enabled` on workspaces and unapproved channels. Those steps also turn Claude off in group direct messages, but they don't cover one-to-one direct messages.

On a Slack Enterprise Grid, the steps might turn Claude off in an approved channel that's shared across the Grid. For one-to-one messages and shared channels, see [Limit Claude Tag to specific channels](https://claude.com/docs/claude-tag/admins/restrict-access#limit-claude-tag-to-specific-channels). The Claude Tag API is beta and Claude Enterprise only.